Three `--kty` values are supported when creating an Azure Key Vault key for Claude's customer-managed encryption keys (CMEK):

- `oct-HSM` is hardware-protected AES at 256 bits and needs a Premium vault. Anthropic strongly recommends it for every new key.
- `RSA-HSM` is hardware-protected RSA at 3072 bits or larger, also in a Premium vault.
- `RSA` is software-protected RSA at 3072 bits or larger, and it works in a Standard or Premium vault.